Who may read a private collection on Flipsnack, the digital flipbook platform, is set by the collection's list of allowed readers. From Claude, a user can look at this list or put a new one in its place. Claude asks first when the list is to be replaced, because that action is flagged as destructive. Both the viewing and the replacing are offered by the Flipsnack connector in the Claude marketplace.